**Before you write to Anthropic about a Claude Tag API failure**

Use this checklist when a request to the Claude Tag API (beta, Claude Enterprise organizations only) has failed and you're considering asking for help.

**1. Gather evidence from the platform.** If you're puzzled by a setting's value in a Slack channel, read what applies in that channel through the API. The result shows every setting along with its origin. If you suspect that a recent change caused the trouble, look at the Claude Tag Activity Feed events, which show the settings that a change touched.

**2. See whether claude.ai can fix it.** A Bundle's domain entries allow or block hosts, and some of them are out of the API's reach. Two error codes point at such entries: `domain_read_only`, and `credential_host_restricted` when it comes back from a domain entry request. For either one, claude.ai is the first place to make the change. Your Anthropic account team is the next stop when the entry doesn't appear there.

**3. Consider a smaller request.** With `credential_host_restricted` on a domain entry you have a third way out. Removing the blocked host from the request avoids the conflict with the block entry, and it needs no one else's help.

**4. Quote the request ID.** Copy `request_id` from the body of the failed response into your message to support.

A message that follows these steps might read:

> We tried to allow a host with a domain entry and got `credential_host_restricted`. We need the host, so we can't drop it. We looked for the block entry in claude.ai and it isn't listed. The `request_id` of the failed call is pasted below.